To check what share of a Claude Code session's input tokens came from the prompt cache, how many requests were made, how many missed, and whether the cache is currently warm, run `/usage` and read the `Prompt cache (main)` line in the Session block. The line needs v2.1.251 or later and shows up once the main conversation has received its first API response. Subagent activity is left out of these numbers. Running `/clear` resets them together with the other Session figures.